After a teammate deleted two IAM roles by hand, a music-licensing search tool stopped receiving new objects from Anthropic in its Amazon S3 bucket. The infrastructure came from Terraform, and the engineer still has the original working directory on the build machine.

That directory is what the fix needs. The bucket is customer-owned storage for Enterprise Frontier Safeguards (EFS), a Claude Platform beta, and its roles must return exactly as they were. The header of the bucket's Terraform file contains the apply command. The engineer runs that command again, from the same folder as before, with the same region and the same values.

Had the folder been lost, the step would be different: contact the Anthropic account team at once. The team should also be told if Anthropic has been unable to write for more than about an hour.